Reading what an agent thought, which tools it called, what it passed to them and what came back takes no code in Claude Managed Agents (beta). The Claude Console's session viewer organizes all of this by model request and shows message text while it streams in. The part of the viewer that does so is the transcript, whose events can also be filtered, copied as JSON or downloaded as JSON.